**Worked example: estimating a bill for Claude Fable 5**

A developer plans to call Claude Fable 5 (`claude-fable-5`) and wants a cost estimate first. Anthropic prices the model by the token, the unit in which text is counted: input tokens cost $10 per million, and output tokens cost $50 per million. Claude Mythos 5 (`claude-mythos-5`) carries the same two rates, so the arithmetic below holds for either model.

**Step 1: Confirm access.** When Anthropic announced Claude Fable 5, it was fully available on the Claude API and on consumption-based Enterprise plans. Subscription plans were to receive it in stages. The developer in this example uses the Claude API.

**Step 2: Check the size of the request.** The input is 200,000 tokens and the expected output is 10,000 tokens. Claude Fable 5 and Claude Mythos 5 both have a 1M token context window, the amount of text that the model can work with at once, so this request fits. Both models also keep adaptive thinking always on.

**Step 3: Price the input.** 200,000 tokens is 0.2 million, and 0.2 × $10 = $2.00.

**Step 4: Price the output.** 10,000 tokens is 0.01 million, and 0.01 × $50 = $0.50.

**Step 5: Add the two.** The request comes to $2.50, and 100 requests of the same size come to $250.

At these rates one output token costs five times as much as one input token. A response of 40,000 output tokens therefore costs $2.00, the same amount as the 200,000-token input.